An engineering manager is tired of assessments that end in "it depends." Before she takes a language change to her leadership, she needs firm answers that she can trace back to specific code.

The feasibility prompt of Anthropic's Claude Code Migration Kit, `prompts/00-feasibility.md`, asks Claude to make three calls for the repository. The first is whether the migration is structure-preserving or a redesign. The second is what verification costs. The third is whether the tests survive the move.

Each call has to end in one committed line that names the files that forced it. The prompt states the rule bluntly: "a call without file paths is no call." She can open the named files and check each conclusion against the code herself.